The quickest test account for a developer of a shift-scheduling product looks like her work login: it belongs to the company's Claude Team plan, already exists as a user in the product, and is logged in on her laptop. She wants to see whether a newcomer can register through the product's Claude connector.

That setup fails each recommendation for testing sign-up from your connector, a Signing in with Claude feature in beta. The test needs a Claude account that can add connectors, preferably on a Free, Pro, Max, or Ultra plan, because on a Team or Enterprise plan the test might be blocked or might add the connector for the whole organization. The product must have no account with that Claude account's email address, so that the test creates a new one. The browser must not be logged in to her product.